**Four prefixed tool names in one Claude plugin**

Four of the 23 tools listed for a web data extraction plugin in the Claude marketplace share a common prefix. Their names end in `rag-web-browser`, `screenshot-url`, `web-fetch` and `website-content-crawler`. The plugin is Apify and the prefix is `apify--`, so the full identifiers read `apify--rag-web-browser`, `apify--screenshot-url`, `apify--web-fetch` and `apify--website-content-crawler`, each with a double hyphen after the word apify.